CAMI (Content and Audience Mapping Intelligent assistant), the marketing agent through which Cox Communications' B2B marketing team runs its campaigns, can yield roughly 32 pieces of marketing content and sales collateral from a single campaign. All of it flows into Salesforce, across 50-100 campaigns annually. According to the June 29, 2026 Claude case study, this personalized content began lifting conversion where the broad approach had stalled and moved campaigns to market faster.